**Design note: the HKCU registry as a Claude Code policy source**

On Windows, Claude Code can read managed settings from a `Settings` value under `HKCU\SOFTWARE\Policies\ClaudeCode`. That location is writable by the user, so it isn't an admin source. The admin sources are remote settings, MDM or OS-level policy (the macOS plist or the HKLM key), and managed settings files, and all three rank above HKCU.

Claude Code selects HKCU only when no admin document is present above it and no host-supplied parent settings supply a restrictive key. "Present" is defined broadly and includes documents that Claude Code can't use. A document counts in any of these cases:

- It gives any policy key a value other than `null`, including a value that Claude Code is unable to read. A policy key is any settings key besides the control keys `wslInheritsWindowsSettings` and `managedSourcesBehavior`.
- It is a managed settings file or a `managed-settings.d` directory that exists but is unreadable.
- It is an HKLM value too large to read.
- It is an HKLM value that Windows denies access to, a case that applies only outside WSL.

An unreadable `managed-settings.json` therefore doesn't cause Claude Code to select the user's HKCU value in its place.

WSL differs in two ways. HKCU takes part there only once `wslInheritsWindowsSettings` is turned on by the HKLM registry or the Windows managed settings file and is also set in the HKCU value. In addition, the managed directory `/etc/claude-code` is itself user-writable on WSL, and `wslInheritsWindowsSettings` is the setting connected to when the Windows managed documents stand above that directory.